`/auto-mode-setup` is a Claude Code command that drafts configuration for auto mode, the permission mode in which a classifier reviews tool calls in place of routine prompts. It draws on your project and your recent sessions in that project to propose `autoMode.environment` entries, which name the repos, buckets, and domains the classifier should trust. Sometimes the draft includes rule entries too. Accepting the draft makes Claude Code write it to `~/.claude/settings.json`. To see the result afterwards, run this in your shell:

```bash
claude auto-mode config
```